Limited service from Anthropic, short of a ban, can leave part of an end customer's traffic working on Claude Platform until the limit ends. Such a limit is a restriction on the customer's user profile. When it comes with an end date, it may apply to certain models only, and stopping service to that customer isn't required. A profile with at least one open action and no ban gets the `enforcement_status` value `restricted` (Claude Platform on AWS doesn't always report actions this way).